**Q: My old code calls the text editor tool `str_replace_editor`. I'm now on a Claude model whose name doesn't begin with claude-3. Is that name still the one to send?**

No, both fields change. In the Claude Academy course "Building with the Claude API", models whose names do not start with `claude-3` use this schema stub, the small tool definition that goes in your request:

```python
{
    "type": "text_editor_20250728",
    "name": "str_replace_based_edit_tool",
}
```

The name `str_replace_editor` belongs with the type `text_editor_20250124`, which the course uses for `claude-3` models. Update the `type` and the `name` together. The version strings for every model version are listed at https://platform.claude.com/docs/en/agents-and-tools/tool-use/text-editor-tool.